Maintainers of a Ruby fitness-class scheduler annotate their code so that a static checker catches mistakes before deployment. Their agent module, built on Claude Managed Agents (beta), marks text blocks with a quoted string. On Ruby SDK v2 (API version `2026-10-21`) the checker rejects those lines and can't find aliases used in method signatures.

The cause is the removal of one-value enum modules for required `type` fields. With Sorbet, the `Type::OrSymbol` and `Type::TaggedSymbol` aliases went with them, and the field is a plain `Symbol`. `OrSymbol` also allowed a `String`, which is why `.new(type: "text")` passed before and fails now. Pass `:text`, or drop the keyword:

```ruby
Anthropic::Beta::Sessions::BetaManagedAgentsTextBlock.new(text: "Hello Claude!")
```

Projects that use RBS signatures see a parallel change. Each affected class's `type_` alias is gone, and the field's type is the literal itself, such as `:text`.